Brewing takes days, and a homebrew-coaching agent on `claude-opus-5` checks in at each stage. Its developer would like to shrink requests during busy brew-day exchanges and perhaps retire the app's transcript database.

Message threads, in beta on the Claude Messages API (beta header `message-threads-2026-08-12`), handle the first wish only. A thread's contents are the conversation, system prompt and tools. They are held in memory, encrypted under a server-managed key, never written to durable storage, and deleted no more than 1 hour after the thread's last use.

During rapid back-and-forth, the agent sends new messages with `"thread": {"type": "continue", "previous_message_id": "<previous id>"}`. After a multi-day fermentation gap the thread is gone, and a continue request returns a 404 error with the code `thread_not_found`. The app then sends the full conversation, `system` and `tools` again with `"thread": {"type": "create"}`, so the transcript database must stay.